**Q: To save round trips, I fetch one Okta token at startup and have my provider function return it forever. Is that fine for Claude API federation?**

No, the provider should hand back a fresh Okta token every time it is called. In Workload Identity Federation, the Okta JWT is exchanged for a short-lived Anthropic access token. Where an Anthropic SDK's identity-token option accepts a token provider, as `identity_token_provider` does in Python, the SDK invokes that provider again whenever the Anthropic access token nears expiry. A token cached indefinitely defeats that renewal design. Move the request to Okta's `/v1/token` endpoint inside the provider function, so each call makes a new request. The calls follow the Anthropic token's approaching expiry, and the SDK decides when to make them.